"Building with the Claude API", a Claude Academy course for software engineers, has three prerequisites. Learners need proficiency in Python programming, basic knowledge of handling JSON data, and access to an Anthropic API key. The expected level differs between the two skills: Python calls for proficiency, while JSON handling calls only for basic knowledge. The course is marked as retiring soon.